Natural, nuanced conversation is the first consideration that Anthropic's customer support agent guide offers for picking Claude over other large language models (LLMs). It applies to teams that treat conversational quality as a priority. The guide credits Claude's sophisticated language understanding with enabling more natural, context-aware exchanges, and it describes those exchanges as feeling more human-like than chats with other LLMs.